Tomás runs infrastructure for a small game studio. He wants Claude Code to follow two things during a deployment: a log file on disk, and a public status server that already broadcasts updates over a WebSocket. He has begun writing a loop that queries the server every few seconds.

He can drop the loop. Claude Code's Monitor tool, which watches things in the background while the conversation continues, handles both sources.

For the log file, as for most watches, Claude writes a small script, runs it in the background, and receives each line of output as it arrives. For the status server, no polling script is needed: since the server pushes events itself, Claude can open the WebSocket directly. Tomás gives Claude the `wss://` URL. Without a `Monitor` allow rule, he is prompted before the connection opens, though in auto mode the classifier decides unless an ask rule applies.